`"passthrough"` is the `access_type` value for a Claude API user profile whose end customer buys API access from you. A user profile registers an end customer so that its requests can be attributed to it. For a customer that uses your product, omit the field, and the profile takes the default, `application`. This Python SDK call registers a buyer of resold access:

```python
profile = client.user_profiles.create(
    name="Example Corp",
    access_type="passthrough",
)
```